"Read and Write Apple Notes" is a desktop extension of the Claude desktop app on a Mac, and it writes to the Apple Notes app on that computer. A note created this way also appears on the user's iPhone, provided Apple Notes is syncing over iCloud. An exercise routine that Claude saves on the Mac can therefore be pulled up on the phone during a workout.